A resource managed by the Anthropic Terraform provider can't move to another platform, organization, cloud account, project, or region. Resources that live inside a workspace, such as agents, skills, and tunnels, also can't move to another workspace. There are two alternatives. You can recreate the resource in the new location, or you can remove it with `terraform state rm` and import one that already exists there.